**Q: Can you walk me through what the Legal Builder Hub's registry-browser actually does, start to finish?**

The registry-browser skill in the Legal Builder Hub plugin (anthropics/claude-for-legal) sums up its purpose as "Search, preview, decide." Its workflow has five steps:

1. Fetch the indexes of the registries on your watchlist.
2. Search them against your query.
3. Present the matching skills.
4. Preview the full SKILL.md of a match when you ask to see it.
5. Add a registry, when you have the URL of one that isn't on the watchlist.

The first four steps take you from a question to reading a candidate skill's whole file. The fifth expands the set of registries being watched.